**So when an IP clause needs sign-off, the memo from ip-clause-review should tell me who specifically approves it?**

Correct. One of the quality checks in the ip-clause-review skill, from the ip-legal plugin in Anthropic's claude-for-legal repository, reads: Approver named per practice profile, not "escalate to legal". The practice profile is the CLAUDE.md file that the plugin's cold-start interview writes, and it records things like the user's approval matrix. Claude takes the approver from that profile. The memo template has a line for it in the bottom-line section:

```markdown
**Approval needed from:** [name, per practice profile]
```